The unpaid first pass over a dynamic workflow run in Claude Managed Agents (beta) has a fixed reading list. Take the phases from `workflow_run.created`. Then, thread by thread, read the first input (an `agent.thread_message_received` event on the thread's own stream) and, where the workflow defined the agent, the `system` on the thread's `agent`. Together these show how the agent's plan split the work and what each thread was told at the outset. This pass precedes the paid request for the workflow text and does not replace it.